**Avoiding hand-copied model limits**

An application that works with several Claude models, such as Claude Opus 5.6, Claude Sonnet 5.6, and Claude Haiku 5.5, may need to know each one's limits and capabilities. One option is to copy those values into a configuration file by hand. Another is to have the application query them in code. The Claude API feature that supports querying a model's limits and capabilities from code is the Models API.